**Q: Can Claude save or overwrite files anywhere on my disk during a Chat or Cowork session? Claude for Government, desktop app.**

No. In Chat and Cowork, Claude's file tools write only to four kinds of locations:

- Folders attached to the session.
- The session's working folder.
- Memory.
- Folders listed in the **Allowed workspace folders** setting on the Config page.

They do not write outside those. In Cowork, Claude can ask to add another folder to the session, and by default Claude for Government prompts you when it does. This answer covers Chat and Cowork only. Code sessions in Claude Desktop run on the workstation itself and follow their own rules for file access.